**Applying a `files.store` change on Docker Compose**

`files.store` names the storage for the Files API (preview) on self-hosted Claude Managed Agents, and every change to it needs this restart. Stop clients and check, from a separate terminal, that no session is `running`. Wait 1 minute longer than `CMA_SANDBOX_MAX_IDLE`, or 2 minutes if it's unset, so idle sandboxes save their memory store files. Then run:

```bash
docker compose stop sandbox
docker compose up -d --force-recreate cma-server sandbox
```

Clients start again after the server's file store test passes and `docker compose logs sandbox` shows `sessions get their files under /mnt/session`.